**Q: Worst case, what happens if we ignore Anthropic's child-safety recommendations for our API product aimed at minors?**

Your organization's Anthropic account may be suspended or terminated. Two situations can lead there. One is failing to implement the safety recommendations after Anthropic has requested it, which Anthropic may do when an organization has a high violation rate and has not put the recommendations in place. The other is a continued high violation rate. Either condition may be enough. Anthropic periodically audits organizations that serve minors through its API(s) for compliance with these safeguards.